Where do the skill files and memory contents in your container come from when you host the sandbox for Claude Managed Agents? They are copies, placed there for the session. The stored versions are held by Anthropic, and any edits to memory sync back from your sandbox. This applies to environments of type `self_hosted`, in which tool execution happens on infrastructure you control while Anthropic remains the store for the agent's skills and its attached memory stores.